**Billing account**

A billing account in Claude for Government is a funding pool that Anthropic sets up for a tenant. It holds a balance of credit measured in dollars. Anthropic adds credit to the account as part of the agency's procurement. Tenant administrators can see each billing account's available balance on the Billing page of the tenant admin area.